**Who can buy more seats for a Claude Enterprise organization?**

When a Claude Enterprise organization needs additional seats, two kinds of members can make the purchase. The first kind holds the built-in role of Owner or Primary Owner, which are also the only built-in roles with access to Organization settings > Organization and access. The second kind holds a custom role in which the Billing permission is set to "Can manage." Holding the Admin role alone is not enough to buy seats.